In a rehearsal upgrade from 0.15.0, a seed-catalog retailer finds that requests to its order-help agent server now fail, although nobody touched the network. A firewall and a Kubernetes cluster sit in the path.

Two network setups cause this when self-hosted Claude Managed Agents is upgraded from 0.16.0 or earlier. In the first, a proxy or firewall has rules for `/cma-onprem/` paths and none for `/cma-server/`, which the new release calls. The fix is to add the same rules for `/cma-server/` and keep the old ones, because old sandboxes and the server's console still use them.

In the second, the `ANTHROPIC_BASE_URL` of the dispatcher, the Kubernetes component that manages sandboxes, answers with a redirect. The new dispatcher doesn't follow redirects, so the value must be the server's final address. Stop the dispatcher before changing it, since a running dispatcher can delete sessions' files during that change.